The WooCommerce Sales & CRO - Automations.app plugin in the Claude marketplace includes ten WordPress ecommerce skills. Between them they cover conversion rate optimization (CRO), product variations and coupon profitability. They also cover troubleshooting of shipping and payment problems, and that troubleshooting applies to two kinds of WooCommerce checkout: Checkout Blocks and classic checkout.